**Worked Example: Tracing a Join Problem Through the Layers**

Suppose a developer's React Native app calls `joinMeeting(config)` from `@zoom/meetingsdk-react-native`, gets a number back, and the meeting does not open. The `zoom-meeting-sdk-react-native` skill from the Zoom plugin for Claude describes three parts to the architecture: a JS wrapper, a native bridge, and the iOS/Android SDK layers. The developer can take them in turn.

**The JS wrapper.** First, the developer confirms that the call is on the wrapper surface. The skill's core APIs are `initSDK(config)`, `isInitialized()`, `updateMeetingSetting(config)`, `joinMeeting(config)`, `startMeeting(config)` and `cleanup()`, so the call is one of the six.

**The native bridge.** A numeric result is the expected form. Both `joinMeeting` and `startMeeting` return numeric status/error codes that come from the native layer. Behavior differences and gotchas are collected in `references/native-bridge-notes.md`.

**The iOS/Android SDK layers.** The wrapper does not replace native setup, since the native Meeting SDK dependencies for iOS and Android still have to be configured. For an iOS build, the developer reviews the Podfile and the optional ReplayKit/app group fields. For an Android build, the items are the Gradle dependency and the options mapping.

If the problem remains, the skill offers troubleshooting documents on common issues, on version drift, and on deprecated items and contradictions. Its `RUNBOOK.md` adds a preflight and debugging checklist sized at 5 minutes.